**Verified domains** are the email domains confirmed as belonging to a Claude for Government tenant, either registered by Anthropic during onboarding or claimed by an administrator and verified through a DNS TXT record. Sign-in checks a new person's email domain against this list and refuses the person if the domain isn't on it. Subdomains count separately, so a tenant that verified only `example.gov` refuses a newcomer whose address is at `sub.example.gov`.